Querying an October 2026 window with `created_at.gte` and `created_at.lt` on a key restricted to one linked organization yields no copied `sso_login_succeeded` entries, even if members signed in that month. Copies are the separate entries that the Compliance API Activity Feed adds for linked organizations when an activity is recorded for the parent organization. December 2026 is the cutoff: nothing earlier has a copy. The gap exists because the feed performs no backfill of copies.